**Ended, still stored, still refused**

An attestation can lapse even though a member tried to renew it in time. On claude.ai's Security posture page, this happens when the renewal was refused over a hidden or unloaded comment, since a refused renewal does not move the end date. Reaching that date ends the attestation, and Anthropic keeps it and its comment stored. The comment-related refusal remains in place afterward.